A graphic designer has arranged her iPhone's Home Screen carefully and does not want to move a single icon. She still wants fast buttons for starting a Claude chat or dictating an idea.

The Claude widget in Claude for iOS can live in Today View, the screen reached by swiping right from the Home Screen or Lock Screen. The widget has buttons for a new chat, dictation mode and taking a photo, and it is available on iOS 18 and above.

She swipes right from the Home Screen or Lock Screen, then follows the same steps used for the Home Screen. She touches and holds a widget or an empty area until things jiggle, taps Edit in the upper-left corner, taps Add Widget, searches for and selects Claude, taps Add Widget, and taps Done. Interactions started through the widget count toward her usage limit.